The exit condition of an agent loop changes when the loop uses async tools on the Claude Messages API. Async tools let the application answer a slow call with `status: "running"` and send the real result afterward. Because Claude can return `stop_reason: "end_turn"` while such a call is open, a loop that exits on that value alone never delivers the outstanding result. The loop has to continue until no call is running.